**Design note: protection, use, and deletion of shared Claude voice recordings**

*Scope.* This note covers audio that a user has chosen to share with Anthropic from voice mode or dictation. Sharing is opt-in, currently exists only in Claude for iOS and Android, and is limited to Free, Pro, Max, and Ultra plans. Team plans, Enterprise plans, and organizations with zero data retention (ZDR) are outside it.

*In transit.* A recording is encrypted while it travels from the Claude app to Anthropic's servers.

*Once saved.* Each shared recording, along with its transcript, is encrypted with its own key.

*Access.* The default is denial. Only approved people and systems can open a recording, and every access is logged.

*Purpose.* Recordings serve to evaluate and improve voice mode and dictation, for example by showing how accurately Claude understands what a user says. They are not used to recreate the user's voice, and they are not used to recognize the user from their voice.

*Retention.* Anthropic keeps a shared recording for 30 days. After that it removes access and deletes the recording from its systems.

*Deletion by the user.* Three actions remove recordings without waiting for the 30 days to pass, and they differ in reach. Deleting a chat deletes any recording kept from that chat. Tapping "Delete shared recordings" deletes every recording the user has shared, across every organization they use Claude in. Deleting the Claude account deletes shared recordings too.